An on-call engineer named Tomasz was ready to blame a malformed token. Claude had reported `injection failed` with HTTP 502 while using an AWS role, and the `AssumeRoleWithWebIdentity` event in CloudTrail held an error code he didn't recognize, neither `InvalidIdentityToken` nor `AccessDenied`.

With Claude Tag's federated agent access, any other code is described in AWS's documentation for Security Token Service (STS), so Tomasz looks it up there. He can also rule the token out by confirming two groups of settings. One is the IAM OIDC identity provider: URL `https://identity.anthropic.com/agents`, with `sts.amazonaws.com` in its audience list. The other is the trust policy: condition keys starting with `identity.anthropic.com/agents:`, correct `aud` and `sub` conditions, and a role that hasn't been deleted or renamed. When both groups check out, Claude's token itself is fine.